**Name is taken** blocks a Claude plugin directory submission in more cases than a duplicate name. It also applies when the whole plugin name is a reserved word such as `claude`, `anthropic`, `official`, `plugin`, `mcp`, or `test`, when it is a marketplace name reserved for Anthropic, or when it presents the plugin as official. A name made only of generic words, such as `test-plugin`, isn't blocked but is held for a reviewer as **Name may be confused with an existing listing**. Build the name around your own distinctive product or project name.